Yuki keeps a folder of shared assets next to her web project and starts her coding assistant in a separate working copy of the repository. She names the assets folder with a relative path and needs to know which folder shell commands will actually get.

In Claude Code, her start combines two flags:

```bash
claude --worktree --add-dir ../assets
```

Claude Code 2.1.327 changed this case. With `--worktree` and a relative `--add-dir` beside the launch folder, the Bash sandbox, where shell commands run confined, is given that folder, not one beside the worktree. Yuki's sandbox therefore gets the assets folder next to where she launched.

Pointing upward works differently. Some `--worktree` starts with a relative `--add-dir` above the launch folder, such as `..`, now give the Bash sandbox only the worktree. A `--bg` (background) session in those starts also gets only the worktree.